An open-source maintainer gave a changelog-writing agent on the Claude API a small token allowance for its whole run. The changelogs came back skipping half the merged work, so she wrote a watcher that tops up the allowance whenever it runs low.

The allowance is a task budget: one pool shared by all requests in the loop, which the model sees counting down. Her setup hits both of its pitfalls. A budget that is too tight can make the model stop early or scale the task down, which fits the thin changelogs. Changing the budget while the task is running invalidates the cache, so each top-up throws away the benefit of prompt caching at that point.

She should remove the watcher, choose one value above what healthy runs need, leave it fixed for the whole task, and check the resulting changelogs on an eval.